`from httpx` and `import httpx` are search strings for an `anthropic` Python SDK 0.x to 1.x upgrade:

```
rg -n -F "from httpx"
rg -n -F "import httpx"
```

They list modules that may hand `httpx` objects to the SDK. Those modules need a look because 1.x moved its HTTP layer from `httpx` to `httpx2`, the maintained fork. A match is only a candidate, since a module using `httpx` solely to call other services is left alone.